**Old completion-style calls are missing after an SDK upgrade**

A Go, Java, Ruby or TypeScript project, or a script built on the `ant` CLI, may find that its oldest way of calling Claude no longer exists once it is on the release for API version `2026-10-21`. The supported route is the Messages API. What disappeared from those SDKs and the CLI is the legacy Text Completions API, which newer models and newer features do not work with.